**I've used Ideals for years. What can the Claude plugin actually do with files and folders in a project?**

The Ideals plugin's Claude marketplace listing includes nine tools for documents and folders. For structure, it has `create_folder` and `create_folders`, plus `get_folder_documents`, which by its name returns the documents in a folder. For working with files, there are `copy_documents`, `download_file` and `get_document_summary`, the last matching the listing's mention of summarising documents. `export_document_index` covers exporting the document index. Deletion appears as two separate tools: `delete_documents` and `delete_documents_from_recycle_bin`. Together these line up with the listing's description of building project structures and searching and summarising documents in an Ideals data room from Claude.